**Q: The data system document in an ASM output is optional provenance, right? I was planning to skip it.**

No. The ASM schema overview in the instrument-data-to-allotrope skill, part of Anthropic's bio-research plugin, says every Allotrope Simple Model (ASM) output MUST include a data system document. It has seven fields:

- `ASM file identifier`: the output filename
- `data system instance identifier`: a system ID, or "N/A"
- `file name`: the input filename that was converted
- `UNC path`: the path to that input file
- `ASM converter name`: the parser identifier, e.g. "allotropy_beckman_coulter_biomek"
- `ASM converter version`: a version string
- `software name`: the instrument software that generated the input file

Where there is no system ID, "N/A" is the listed value for `data system instance identifier`.